**Which Claude models need a date in their Google Cloud ID?**

Five models are listed with a date attached to their ID on Claude Models on Google Cloud (Google managed). Claude Opus 4 and Claude Sonnet 4, both deprecated, share one date: `claude-opus-4@20250514` and `claude-sonnet-4@20250514`. The deprecated Claude Opus 4.1 is `claude-opus-4-1@20250805`, and the deprecated Claude Opus 4.5 is `claude-opus-4-5@20251101`. Claude Haiku 4.5, which carries no deprecation mark, is `claude-haiku-4-5@20251001`. In every case an `@` character separates the name from the date.